A user may agree with most suggested CRM edits and reject one. In Anthropic's fictional Acme scenario, the user accepts everything except moving the close date, reasoning that the customer's estimate might be optimistic. The remaining items are written to HubSpot, the `closedate` property keeps its May 15 value, and the report says "Close date unchanged per your call." This selective approval, followed exactly, is shown in the cleanup example for the Small Business plugin's crm-autopilot skill.